Beatriz owns her advertising agency's Claude workspace and has finished moving staff onto team-specific permissions. She hesitates over the company-wide switch for Cowork because only the creative team is meant to have it.

She can turn it on. On a Claude Enterprise plan, once custom role permissions are in place, enabling a feature at the organization level doesn't hand it to everyone. The toggle makes the feature available for role-based assignment, and custom role permissions control who can use it. For settings managed by role-based access control (RBAC), both the organization setting and the role setting must be on for a member to get access.

This relies on migration being complete, since custom roles apply only to members whose role is "Custom." After enabling the feature in Organization settings > Cowork, Beatriz can ask an excluded member to look. They should see it greyed out with "Contact your admin to request access to this feature."